Auto memory is a Claude Code feature in which Claude saves learnings across sessions. Claude builds this memory itself while it works, so you do not have to write anything for it. That sets auto memory apart from `CLAUDE.md`, the markdown instruction file that you add to the project root yourself and that Claude Code reads at the start of each session.